**Q: Our team figured more reasoning can only help, so we were planning to switch on extended thinking for every Claude API call from day one. Any reason not to?**

Yes: cost and latency. Extended thinking lets Claude reason through a problem before its final response, but you pay for the thinking tokens and each response takes longer. Let your prompt evaluations, the tests that measure how accurate your prompts' outputs are, make the decision.

Begin by running your prompts without thinking. Then optimize the prompt thoroughly. If accuracy still doesn't meet your requirements after that optimization, consider enabling extended thinking. The feature is meant for cases where standard prompting isn't quite getting you there, so a prompt that already meets your accuracy target doesn't call for it.